Collecting the names of the declining model and its successor from a Claude API response means reading two nested fields. This applies to requests sent with the beta `fallbacks` parameter, which re-runs a declined request on another model. The declining model is in `from.model` and the continuing one is in `to.model`, both on a `fallback` content block. TypeScript code narrows on `type` before touching them:

```typescript
const handoffs: string[] = [];
for (const block of response.content) {
  if (block.type === "fallback") {
    handoffs.push(`${block.from.model} -> ${block.to.model}`);
  }
}
```

Expect one entry per model that ran and declined in the turn, and none on sticky turns.